At a company with several workspaces in one Enterprise Grid, a security architect named Olu wants only the release channel's Claude to reach a deployment role. He wrote the trust policy to accept that single agent, and last week someone shared the public channel across workspaces.

Olu should revisit the policy. In Claude Tag's federated agent access, a rule can be pinned to a subject, the value in Claude's identity token that identifies the agent. After a public channel is shared inside an Enterprise Grid, other Claude Tag sessions can use its agent ID, such as sessions in other public channels shared the same way. A rule pinned to that agent's subject accepts tokens from all of them.

His trust policy may therefore admit sessions outside the release channel, and he should weigh that before pinning any rule to a shared public channel's agent.